Kwame, a QA tester, wants Claude to hold on for the result of a server-side test suite in his interactive Claude Code terminal session instead of carrying on without it. The suite runs as an MCP task, a long Model Context Protocol tool call that the server handles itself. Setting `CLAUDE_CODE_DISABLE_MCP_TASK_BACKGROUND` to `1` makes Claude wait for a task's result, and the `env` block of `settings.json` is one place for it:

```json
{
  "env": {
    "CLAUDE_CODE_DISABLE_MCP_TASK_BACKGROUND": "1"
  }
}
```

Two cautions apply. While Claude Code's automatic backgrounding is on, the call still moves to a background task after two minutes by default. Kwame also has to stay in the session until the call ends, since exiting or backgrounding the session loses the call's result.